**Q: Was there real demand behind MCP tasks, or was it a theoretical design exercise?**

SEP-1686 (created 2025-10-20), which proposed tasks for the Model Context Protocol (MCP), cited use cases that Amazon had seen internally and with external customers. Two examples:

- **Healthcare and life sciences:** customers were wrapping computational tools that analyze molecular properties and predict drug interactions, processing hundreds of thousands of data points per job. These workflows took upwards of several hours, which made retries undesirable and called for a way to actively check status.
- **Enterprise automation platforms:** large customers wanted to dispatch processes concurrently and collect results later. They were considering an application-level system outside MCP, backed by webhooks, and ideally wanted built-in status checking so that they would not have to build their own notification systems.